A help desk technician at a logistics company wrote a personal gateway token onto a manager's directory account for the Claude Office add-in. The write succeeded, the value is there when she checks, and a full day has passed, yet the add-in still ignores it and shows no error.

She should look at the manifest, the XML file that configures the add-in. Per-user extension attributes, the fields that the `update-user-attrs` command of the `claude-for-msft-365-install` plugin writes on Entra users, require this setting in the manifest:

```
entra_sso=1
```

The add-in receives those attributes as claims in the user's Entra token. Without `entra_sso=1` it never acquires an Entra token at all, so the attributes are never read. They silently do nothing, which explains the missing error message. The fix is to get `entra_sso=1` into the manifest; the plugin's `/claude-for-msft-365-install:manifest` command generates the customized manifest XML.